**Why no Claude Tag agent passes a prefix equality test**

Every subject in a Claude Tag federated agent access token has an agent ID after `wimse://identity.anthropic.com/org/<your organization ID>/agent/`. A Google Cloud attribute condition written as `assertion.sub == "wimse://identity.anthropic.com/org/<your organization ID>/agent/"` therefore accepts no agent at all. Equality works only when the right-hand side is one agent's complete subject. When the goal is to match on the prefix and admit the organization's agents, the function to call on `assertion.sub` is `startsWith`.